Which setup steps can be skipped when the link to Claude already exists? An engineer at a recycling-pickup service hopes to run only the certificate-related ones for a replacement deployment, then shut the old one down straight away.

For a certificate option change on an MCP tunnel in Claude Enterprise, follow the Helm setup or the Docker Compose setup from start to end, as another install of an existing tunnel. Use the new certificate option, plus any replica count that you chose to stay within three tunnel clients (pods and hosts across all installs).

The shutdown has a gate. Move added hosts and remove the first install only once the second install passes the setup page's tool call test. The exception is a first install that was removed early, which applies only under three specific certificate authority conditions.